Leftover build files have fooled Jonas before: a suite passed on his laptop with old compiled classes still lying around. Now he is checking a modernized warehouse system and wants the tests to run against what is really there.

The `modernize-verify` command in the code-modernization plugin for Claude Code re-runs the tests from clean. For each module (for a same-stack uplift, the units the baseline covers), Claude first deletes the build output and runner caches: `target/`, `build/`, `bin/`, `obj/`, `__pycache__/`, `.pytest_cache/` and `.jqwik-database`, or it uses the stack's clean command when that works offline. It then runs the full suite, not a subset. For an uplift, the command to run is the one recorded in `BASELINE.md`. With Maven, Claude also adds this flag:

```
-Dmaven.test.failure.ignore=true
```